**Paying to cache the same long conversation twice**

A security training platform holds long tutoring conversations with Claude and uses prompt caching, which reuses a cached prompt prefix from a recent request. Late in a session, a safety classifier on the model declines a request, as can happen on some Claude models. The app retries on another model, and the developer worries about being charged a second time for writing the whole history to the cache.

Fallback credit on Claude Platform is the feature for this case. It bills the retry of a refused request on another model as if the conversation had been on that model from the start. The result is that you do not pay the prompt-cache write twice. It concerns retries that follow a refusal and move to a different model, which is the situation in this tutoring session.